Before it can assemble requests for the Claude Message Batches API, a Python script brings in two types by import. One wraps an identifier (`custom_id`) and the call's parameters (`params`), and the other holds those parameters. The wrapper is `Request`, imported from `anthropic.types.messages.batch_create_params`. The parameter type is `MessageCreateParamsNonStreaming`, found in `anthropic.types.message_create_params`.

```python
import anthropic
from anthropic.types.message_create_params import MessageCreateParamsNonStreaming
from anthropic.types.messages.batch_create_params import Request

client = anthropic.Anthropic()
params = MessageCreateParamsNonStreaming(
    model="claude-opus-5-6",
    max_tokens=16000,
    messages=[{"role": "user", "content": "Explain quantum computing basics"}]
)
batch = client.messages.batches.create(
    requests=[Request(custom_id="request-2", params=params)]
)
```